Seeing every Claude request twice in an observability platform has two possible explanations. If a second library instruments the Anthropic SDK alongside the SDK's built-in OpenTelemetry tracing, turn one of them off. Otherwise, the pair is the span emitted by the SDK and the span emitted by the API for the same request, and these carry identical names. To work out which is which, compare the span kind or `service.name`.